Subagents, the helper agents to which Claude delegates single bounded jobs, bring two benefits according to Anthropic's guide for the legal industry. They keep long matters from overloading a single context window, and they let firms put tighter tool restrictions on the parts of a workflow that touch sensitive systems. Plugins can package subagents alongside skills and connectors so that a practice area ships with the right helpers built in.